To get around a required field in a public library system's config template, a developer fills the guidance slot with two blank lines. For individual Slack channels this wipes the guidance. For the shared Claude setup, the same value comes back as `400`.

The shared setup is a Claude Tag Bundle, and its instructions accept different values from those of a Slack channel or workspace. On a channel or workspace, text with no visible character clears the instructions. On a Bundle, Update Bundle refuses text that isn't empty but has no visible character, such as only white space. The one exception is text identical to the instructions already stored, which skips that check.

The template code should turn blank input into an empty string, `"instructions": ""`, which clears a Bundle's instructions. The Claude Tag API is a beta limited to Claude Enterprise organizations.